**If our internal PIA trigger isn't met, does the claude-for-legal triage skill go straight to PROCEED?**

No. In Step 2, the use-case-triage skill in the privacy-legal plugin of Anthropic's claude-for-legal repository has Claude read the house trigger criteria, your organization's own rules for when a privacy impact assessment (PIA) is needed. They live under `## PIA house style` in this file:

```
~/.claude/plugins/config/claude-for-legal/privacy-legal/CLAUDE.md
```

When the house trigger is met, the classification is PIA REQUIRED at minimum. When it is not met, Claude must carry on to Step 3, the mandatory assessment check, before concluding PROCEED, the classification meaning no PIA is needed. The skill's reason is that some activities need a PIA regardless of internal policy.